A florist delivery network depends on a scheduled deployment and a mobile backend that both start agent sessions. Its platform engineer has to disable agent-written orchestration scripts without interrupting either one.

Order matters when turning off dynamic workflows (in beta) on self-hosted Claude Managed Agents, because while they are off, a session can't start with an agent that still has them.

1. List the agents, find those whose multiagent type is `multiagent_20261001`, and have their owners turn workflows off in the agent's workflow settings.
2. Where a scheduled deployment or a client uses an earlier version of such an agent, ask its creator to switch to the new version.
3. Only then add the server setting to the settings file (not `.env`) and apply the change:

```yaml
workflows:
  enabled: false
```

Open runs continue until they finish or are ended.